Claude on Amazon Bedrock keeps AWS as the data processor and operates within the AWS boundary. In its May 11, 2026 announcement of the Claude Platform on AWS, Anthropic described Bedrock as a good fit for companies that have strict regional data residency requirements or that need their data processed exclusively within AWS's infrastructure.